A request that uses the MCP connector from Java carries both a server entry and a tool entry. The server entry comes from `.addMcpServer(...)`. The tool entry is a toolset that takes a server name and is added like other tools, through `.addTool(...)`:

```java
.addTool(BetaMcpToolset.builder().mcpServerName(...).build())
```

Both calls go on one Claude API request to the beta endpoint, `client.beta().messages()`. The toolset class in the Anthropic Java SDK is `BetaMcpToolset`.